**Q: I'm the system admin at our plant, and I'm new to all this. Someone wants to hook one of our systems up through Claude for Manufacturing. At what point do I find out what the thing can actually see?**

Before it exists. The custom-connector skill in Anthropic's Claude for Manufacturing plugin tells Claude to say plainly what a connector will be able to reach before the connector is created, not after. The skill's reason is your role: the customer's admin grants access based on what they are told. It warns that discovering afterward that the scope was broader than expected is how a plant stops trusting the next connector request.